**Q: Our Claude apps gateway stopped starting after I edited the plugin marketplace settings to set levels plugin by plugin. Is that related?**

Yes, if the edit added `"by_plugin"`. A Claude apps gateway doesn't start with that value in its configuration, so don't use it there. `"by_plugin"` is one value of `installationPreference`, the field in a Claude Desktop on 3P plugin marketplace entry that sets how plugins reach users. It gives each plugin its own level in Claude Desktop 20.3155.0 or later, but the gateway restriction applies separately from that version requirement.

Change the value to `"available"`, `"auto_install"`, or `"required"`, each of which applies to the whole marketplace. Remove the entry's `plugins` field as well, because it's valid only with `"by_plugin"`.